**Q: One very active repo is eating most of our Code Review budget each month. Can we cap it without limiting the others?**

Yes. The Claude Code 2.1.354 release (December 21, 2026) added optional monthly spend limits per repository, found in the Code Review admin settings. Their purpose is to stop a busy repository from using up your budget.

There are two ways to apply them. You can set a default limit for each repository, or you can set a limit for just one. Your case fits the second option: give the active repository its own monthly limit. The limits are optional, so an admin has to choose to set them.